Debugging a preserved-thinking break on the Claude API sometimes means looking further back than the request that reported it. If a harness changed its prompt or tool list, or removed thinking blocks, while moving the conversation down to an older model, that turn shows no edit. The problem appears once Claude Fable 5.1 handles a turn again, so the code to inspect is what ran at the downgrade.